# Troubleshooting writes to Claude Tag settings

These entries cover the Claude Tag API (beta, Claude Enterprise organizations only), which changes how Claude works in Slack channels and workspaces.

**An update was written without `settings`.** Update Slack Channel and Update Slack Workspace require that object. Only Set Up Slack Channel treats it as optional.

**Writing `environment_id` returns `404`.** The organization doesn't have the environment or self-hosted runner pool that the ID names. Check the ID.

**Writing `environment_id` returns `400`.** An archived environment produces this status. Choose an active one. If the ID belongs to a restricted pool, separate rules apply to it.

**Long instructions don't fit.** The `instructions` setting accepts at most 8,192 characters. The count is taken after leading and trailing white space is trimmed, so removing that padding doesn't help.

**One bad value was refused, and the good values weren't saved.** When any value is refused, the API stores no setting from that request. Correct the value and send all the intended settings again. If the request was a setup, the channel stays set up even though its settings weren't stored.

**The request returns a `409` conflict error.** Another change was made while the request ran. A `409` usually means that no setting was stored, which isn't a guarantee, so read the channel or workspace to see what it holds.

**A response still shows an environment that was archived later.** The API checks the environment and the model only when they're written. After a later change to either one, responses continue to return the stored value.